**I tried finding the discovery document on `auth.claude.com`, since that's where Claude sign-in sends users. Wrong place?**

Wrong host. Signing in with Claude (beta) splits its URLs across two hosts.

`identity.anthropic.com` serves the identity metadata. The issuer is `https://identity.anthropic.com/users`, the discovery document is at `https://identity.anthropic.com/users/.well-known/openid-configuration`, and the key set is at `https://identity.anthropic.com/users/jwks.json`.

`auth.claude.com` serves the OAuth endpoints:

- Authorization: `https://auth.claude.com/oauth/authorize`
- Pushed authorization request: `https://auth.claude.com/v1/oauth/par`
- Token: `https://auth.claude.com/v1/oauth/token`

The discovery document might not list every endpoint that your app needs. When one is missing, use the general OAuth endpoint URLs that sign-in shares with Linked billing.